`https://api.zoom.us/v2` is the base URL of the Zoom AI Companion API, as given in the `ai-companion.md` reference of the Zoom plugin in Anthropic's knowledge-work-plugins repository. A base URL is the common prefix placed before each endpoint path. Joined to the API's conversation archive path, it gives this request address:

```
GET https://api.zoom.us/v2/aic/users/{userId}/conversation_archive
```